The term "restricted changes" applies to certain Claude organizations using the Claude Tag API, a beta for Claude Enterprise organizations only. An organization in this position can't add repositories, plugins, credentials, or domain entries to a Claude Tag Bundle. Because adding is blocked, removal can be a one-way step: whatever the organization takes out of the Bundle, it might be unable to add back. Check whether the organization is restricted before removing any of these four kinds of item.